**Default effort after a Claude model migration**

Default effort, the level a Claude model uses as its baseline for `output_config.effort`, differs by model. The token allocation behind each named level can also change between models. After a model migration, run a fresh effort sweep (the same samples measured at several levels) starting from the new model's own default, rather than carrying over the level chosen for the previous model.